Server-side recording is the method behind Compliance API local sessions, the conversations Claude Enterprise users run on their own machines. Anthropic records each conversation as the client's requests reach the Claude API. The device gets no installed component, and collection stops at the requests the client already sends. A transcript consequently shows what Claude was asked to do and what it returned. File and network activity appears solely through tool calls and tool results, and whatever never reaches the API, such as local files the session never sent, goes uncaptured.